`evaluated_permission === 'ask'` on a tool-use event in Claude Managed Agents marks a call that needs the client's approval. The field appears on `agent.tool_use`, `agent.mcp_tool_use` and `agent.custom_tool_use` events. When it holds `'ask'`, the session goes idle waiting for a decision, and the client supplies one by sending a `user.tool_confirmation` event. Async tools are an exception: only the call waits, and the idle might not come.